**The two non-negotiable rules of the hill-climbing loop**

The non-negotiable rules govern every round in which a Claude-powered app is changed and re-scored on a fixed eval. Rule one limits transcript reading to the train split, the cases set aside for studying failures; held-out test transcripts stay unopened. Rule two says that the eval set and the budget stay as agreed unless the user is consulted first. No round is exempt from either rule.